**Max script length per clip in QuickDesign's UGC workflow?**

Keep it to 30 words or fewer. The QuickDesign UGC video pipeline warns against fitting more than 30 words into a single Seedance segment, because the pacing collapses to "chipmunk speed". The figure lines up with the pipeline's default model, Seedance 2.0 reference-to-video (`seedance-2.0-r2v`), whose segments run on an integer duration grid of 4–15 seconds. The document's guide for natural speech is about 30 words in 15 seconds, at 2 words per second. Longer scripts are handled as multi-segment videos, with Segment 1's audio passed as `--reference-audio` to later segments so that the voice stays the same.